Marking a user profile as eligible doesn't grant Enterprise Frontier Safeguards (EFS) on its own. Under EFS for customer traffic (beta), where customers must be eligible, the company serving Claude checks each one on its own systems and sets the mark on the user profile, the API record that identifies that customer's requests. Anthropic then approves or declines it. One exception exists: a company that Anthropic has told its customers apply directly performs neither the check nor the marking.